**Porting notes: moving dream code off the Python SDK**

A team has a Python script that drives Claude Managed Agents dreams (research preview jobs that rebuild a memory store from past sessions). Parts of it are moving to Go, to C# and to a hand-written HTTP client. The original contains these calls:

```python
dream = client.beta.dreams.retrieve(dream.id)
print(dream.usage.input_tokens)

session = client.beta.sessions.create(
    agent=agent_id,
    environment_id=environment_id,
    resources=[{"type": "memory_store", "memory_store_id": output_store_id}],
)
```

**What the script hides.** No beta header appears in the code because the Claude SDK attaches the correct one per call. A client that builds its own requests has to reproduce that mapping:

| Kind of call | Beta header |
| --- | --- |
| Dream | `dreaming-2026-04-21` |
| Session | `managed-agents-2026-04-01` |
| Memory store | `agent-memory-2026-07-22` |

**First trap: one shared header.** Setting `managed-agents-2026-04-01` as a client-wide default is enough for the session call above and insufficient for the dream call. Dream endpoints are accessible only when the request includes `dreaming-2026-04-21`.

**Second trap: the third header.** The script later deletes output stores that reviewers reject. Those are memory store calls, which have a header of their own, `agent-memory-2026-07-22`, distinct from the other two.

**Third trap: field names.** The exact token totals that a dream is billed for are read from `usage` on the dream resource. Go and C# code reads the same data from `Usage`. Other fields change case in those two languages as well: `status` becomes `Status` and `outputs` becomes `Outputs`.